A program manager at a university worries that an AI assistant will give vague or wrong answers about her projects because it has no idea how tasks, people and plans relate to one another. Asana's answer to this problem is the Asana Work Graph. As Anthropic's customer story on Asana describes it, the Work Graph is a data model that captures work-related relationships, context and information across an entire organization. That structure matters because it allows AI to access the context it needs to surface reliable, accurate insights. Asana integrated Claude into the Work Graph, and Claude powers Asana AI, the company's AI offering.